PHP and Ruby applications that call Claude through Google's Agent Platform each install the Anthropic SDK together with a Google auth package. For PHP, `composer require anthropic-ai/sdk google/auth` handles both at once. For Ruby, the steps are `bundle add anthropic` and `bundle add googleauth`. After installation, requests to Claude Models on Google Cloud (Google managed) go through `Anthropic\Vertex\Client` in PHP and `Anthropic::VertexClient` in Ruby.